Three endpoint fields in the discovery document for signing in with Claude (beta) point to `auth.claude.com`:

| Field | URL |
| --- | --- |
| `authorization_endpoint` | `https://auth.claude.com/oauth/authorize` |
| `pushed_authorization_request_endpoint` | `https://auth.claude.com/v1/oauth/par` |
| `token_endpoint` | `https://auth.claude.com/v1/oauth/token` |

The first is the base of the authorization URL, the second accepts pushed authorization requests (PAR), and the third handles token requests. Only the PAR and token paths begin with `/v1`.